An application that sends requests to Claude and a script that manages the organization do different jobs, and a Claude Console organization has a key for each. Managing the entire organization is the job of a Console Admin API key, which only an admin can create. Calling Claude, whether in a single workspace or across several, is the job of a Developer API key.